# Code review: a TypeScript `/etc` guard for the Claude Agent SDK

A pull request added a `PreToolUse` hook, a Claude Agent SDK callback that runs before a tool call, to deny file changes under `/etc`. The reviewer left two comments.

**Comment 1: field placement.** The draft put `systemMessage` inside `hookSpecificOutput` and `permissionDecision` outside it. The positions are the reverse. `systemMessage`, the text shown to the user, belongs at the top level of the returned object. `hookEventName`, `permissionDecision` and `permissionDecisionReason` are nested in `hookSpecificOutput`. The corrected callback reads:

```typescript
const blockEtcWrites: HookCallback = async (input, toolUseID, { signal }) => {
  const preInput = input as PreToolUseHookInput;
  const toolInput = preInput.tool_input as Record<string, unknown>;
  const filePath = toolInput?.file_path as string;

  if (filePath?.startsWith("/etc")) {
    return {
      systemMessage: "Remember: system directories like /etc are protected.",
      hookSpecificOutput: {
        hookEventName: preInput.hook_event_name,
        permissionDecision: "deny",
        permissionDecisionReason: "Writing to /etc is not allowed"
      }
    };
  }
  return {};
};
```

The function is typed as `HookCallback`. It casts `input` to `PreToolUseHookInput`, treats `tool_input` as a `Record<string, unknown>` to read `file_path`, and returns `{}` when the path is somewhere else.

**Comment 2: duplicated registration.** The draft listed the callback twice, once for Write and once for Edit. A matcher, the pattern tested against the tool name, can name several tools as an exact list separated by pipes, so related tools share one callback through a single entry:

```typescript
const options = {
  hooks: {
    PreToolUse: [{ matcher: "Write|Edit", hooks: [blockEtcWrites] }]
  }
};
```

The same syntax extends to longer lists. The matcher `Write|Edit|NotebookEdit` triggers a hook for three file modification tools: Write, Edit and NotebookEdit.